Who executes the query when Claude Opus 5.6 looks something up online during a Claude API request? The API does: it performs each search and passes the results back to the model. Opus 5.6 chooses the moments to search from what the prompt asks, may go through that cycle multiple times in one request, and closes its turn with an answer that cites its sources. This flow begins when the request includes the web search tool.